The advisor (beta), a model that gives mid-generation guidance to the model doing a task, exists in two forms on Claude Platform:

| | Messages API | Claude Managed Agents |
| --- | --- | --- |
| Setup | tool definition of type `advisor_20260301` in `tools` | `advisor` setting in the agent's `multiagent` block |
| Output | `advisor_tool_result` blocks in the response | thread events on the session's event stream |

Neither row carries over between the columns. Porting an integration from one API to the other means rewriting both the configuration and the code that reads the advice.